**Direct-path template check in the `cma-dispatcher` preflight**

On the direct path, where `cma-dispatcher` creates each CMA session's Sandbox itself, the preflight examines the SandboxTemplate's structure. The template needs `fetch` and `worker` containers, `shareProcessNamespace` unset or false, and `automountServiceAccountToken: false`. Every container, init containers included, needs a cpu and a memory limit. Every volume must be an emptyDir, configMap, secret or persistentVolumeClaim volume, or a projected volume with a configMap or secret source. None may use a hostPath or project a service-account token, ClusterTrustBundle or PodCertificate.